# Memo to a new teammate: Claude Opus 4.5 on Microsoft Foundry

You are taking over two Azure subscriptions, so here is what the November 23, 2026 deprecation notice for Claude Opus 4.5 (`claude-opus-4-5-20251101`) means for each of them. A deprecated model still works, but it has a retirement date, after which requests fail.

**Our deadlines differ by subscription.** Microsoft Foundry is an Anthropic-operated platform, and the notice gave it a conditional later date. An Azure subscription that sent requests to Claude Opus 4.5 before January 22, 2027 keeps the model until February 22, 2027. Any other subscription follows the standard date, January 22, 2027. Production calls the model daily, so it qualifies for February 22. The new analytics subscription has never called it; if that remains true, January 22 applies there.

**Our target has a condition attached.** The notice told developers to move to Claude Opus 5.6 (`claude-opus-5-6`). That model carries a data retention requirement. Organizations unable to meet it were pointed to Claude Opus 5.5 (`claude-opus-5-5`). Confirm which case applies before you change the model ID.

**Code preparation can start now.** The Claude Opus 5.6 migration guide lists what to change when leaving Claude Opus 4.5. Most of its items also apply to Claude Opus 5.5, but some do not. If we land on 5.5, compare the two versions using "What's new in Claude Opus 5.6" before applying every step.

**Don't wait for an email.** Anthropic emails customers with active deployments on the Claude API. Cloud platform users, including those on platforms Anthropic operates, should check which retirement dates apply to them.